Some shopping requests cannot be settled by one search for a named item. The customer may list several constraints, shop for a gift, weigh candidates already in view, or face a search that returned nothing or only sold-out goods. In Anthropic's `anthropics/commerce-agents` repository, the customer-facing shopping agent has a skill for working such needs into a shortlist with a pick, and the skill is unnecessary when a single search for the named thing suffices. That skill is `search-discovery`, defined in `shopping-agent/skills/search-discovery/SKILL.md`.